**Case comparison: three applications, one watermark rule**

A studio runs three applications on the Claude API. Each one stands in a different position toward Anthropic's text watermark, which text from supported Claude models carries, and toward the sampling parameters `temperature`, `top_p`, and `top_k`.

*The recipe writer* calls Claude Opus 4.5, relies on the watermark, and sends no sampling parameters, either from its own code or from its client library. It has no work to do. The watermark calls for no change to requests and none to the code that handles responses.

*The name brainstormer* calls Claude Sonnet 4.6 with a non-default `temperature`, and nobody depends on its output being watermarked. The instruction to omit the three parameters comes with a condition: it holds when the output needs to carry the watermark. That condition isn't met here, so the instruction doesn't require dropping `temperature`. The studio simply notes that this output might not carry the watermark.

*The newsletter drafter* calls Claude Opus 4.6 with a non-default `top_p`, and its owner relies on the watermark. Only this application combines reliance on the watermark with a non-default sampling value, which is the case that needs attention. Its output might not carry the watermark, so the owner takes `top_p` out and confirms that `temperature` and `top_k` are absent too.

All three outcomes depend on the models being among the six that the sampling guidance names: Claude Opus 4.6, Claude Sonnet 4.6, Claude Opus 4.5, Claude Sonnet 4.5, Claude Haiku 4.5, and Claude Opus 3 (model access on request). On each of them, a request that must yield watermarked text leaves out all three parameters.